A product might answer users live through the Messages API while a bulk evaluation runs asynchronously in the background. The background work has no effect on the Messages API rate limits that govern the live traffic. It is constrained instead by a limit on the number of requests in need of processing and by HTTP request-based limits, which together form the Message Batches API rate limits.